**Worked example: matching a browsing task to Brave (AppleScript) tools**

Suppose someone has added the Brave (AppleScript) extension to Claude and wants to find an open tab in Brave Browser, refresh it, read it, visit another address and then tidy up. Each step corresponds to one of the extension's tools, the named actions it gives Claude. The sequence below is an illustration of how the tool names map onto such a task.

1. Seeing which tabs exist is the job of `list_tabs`, while `get_current_tab` identifies the current one.
2. Moving to the wanted tab calls for `switch_to_tab`.
3. Refreshing that tab falls to `reload_tab`.
4. Reading the page is handled by `get_page_content`.
5. Visiting the second address uses `open_url`. The other navigation tools, `go_back` and `go_forward`, move backward and forward.
6. Tidying up at the end means `close_tab`.

Steps 1, 2, 3 and 6 use all five tab-related tools of the extension, and step 5 names its three navigation tools. One tool remains unused in this task: `execute_javascript`, which runs JavaScript in Brave Browser.

Behind these actions, the extension controls the browser programmatically through Brave's AppleScript API, the interface that gives the extension its name. Using Brave's API does not imply a relationship with the company. According to its listing, the extension is not affiliated with Brave Software, Inc., and it is not endorsed by Brave Software, Inc. either.